After `user.interrupt` is sent to a Claude Managed Agents session, the client drains the event stream, meaning it keeps reading events until the session is truly done. Two conditions end the loop: a `session.status_terminated` event, or a `session.status_idle` event whose `stop_reason.type` is not `requires_action`. In TypeScript:

```ts
for await (const event of stream) {
  if (event.type === 'session.status_terminated') break
  if (
    event.type === 'session.status_idle' &&
    event.stop_reason.type !== 'requires_action'
  ) break
}
```

Once the loop exits, `sessions.retrieve()` can verify the resulting state.